Staging and production for a solar installer's quoting assistant use different tunnels, and the CI pipeline builds its provisioning command by string substitution. The developer would prefer one fixed command, with the differences held in each environment's variables.

`setup init`, the provisioning subcommand of the setup component for MCP tunnels on Claude Platform (research preview), reads two of its flags from the environment:

- `--api-url`, the Claude API base URL, is also read from `API_URL`. This value is required, so one of the two must supply it.
- `--tunnel-id`, the `tnl_...` ID of the tunnel to attach to, is also read from `TUNNEL_ID`. It is optional. When it is omitted, `setup init` creates a tunnel or reuses the ID already stored in the output.

With both variables visible to the `setup` process, each environment can run the same line:

```bash
docker compose run --rm setup init --output dir:/path
```